Suppose a teammate publishes a version of a Claude skill by some route other than Terraform, while the skill (a directory with `SKILL.md` at its root) is also managed in a Terraform configuration. On the next apply, the files declared in that configuration are published once more. The Anthropic Terraform provider documents this behavior for its `anthropic_skill` resource.